To have an agent fix flaky tests in an online shop's codebase, a developer has been zipping the project and pasting files into prompts one at a time. He would prefer the agent simply have the GitHub project in its working folder.

Claude Managed Agents (beta) can mount a repository as a session resource, an item attached to a session through the `resources:` list. In the Ruby SDK the entry has `type: "github_repository"`, the repository `url`, a `mount_path` saying where it appears, and an `authorization_token`:

```ruby
session = client.beta.sessions.create(
  agent: agent.id,
  environment_id: environment.id,
  async_tools: {type: "enabled"},
  resources: [
    {
      type: "github_repository",
      url: "https://github.com/org/repo",
      mount_path: "/workspace/repo",
      authorization_token: "ghp_your_github_token"
    }
  ]
)
```

The agent and environment must already exist. With this entry, the shop's code is mounted at `/workspace/repo`.